**Reviewing verified domains from the Console side**

Someone working in Claude Console who wants to know how the organization's verified domains are used across Claude organizations can look it up without switching to claude.ai. The URL to open is platform.claude.com/settings/identity, which is Console's Identity and access section. Inside it is a Domains section, and the item to click there is "Domain memberships". The counterpart in Claude is the Organization and access section at claude.ai/admin-settings/organization.